A geography tutor added the Map example to Claude Desktop for a quick look and now wants to keep it all term, running the same release in every lesson. Map is an example server for MCP Apps, the interactive UI that an MCP server renders inside a Claude conversation.

The standard entry in `claude_desktop_config.json` runs the server with `npx`, which fetches the latest published version each time. An entry that stays beyond a trial should therefore pin a version by appending it to the package name, as in `@modelcontextprotocol/server-map@2.0.1`:

```json
{
  "mcpServers": {
    "map": {
      "command": "npx",
      "args": ["-y", "@modelcontextprotocol/server-map@2.0.1", "--stdio"]
    }
  }
}
```

The tutor saves the file and restarts Claude Desktop. The same advice covers the Customer Segmentation, ShaderToy, and Sheet Music entries, which also run through `npx`.